mTLS was not included among the options for the OAuth client credentials flow in SEP-1046, the Model Context Protocol (MCP) proposal created on 2025-07-23 for machine-to-machine authorization. SEP-1046 named only JWT Assertions as per RFC 7523 and client secrets via HTTP Basic authentication, and it left out every other option, citing mTLS as an example. The proposal is a Final historical record, so anyone evaluating authentication methods for MCP today should check the current specification and its changelog.